**Q: Do I need to book a maintenance window for the automatic server certificate renewal on our Claude Enterprise MCP tunnel? I expect the proxy has to bounce.**

No restart is involved. With the setup token or your own CA option, renewal runs daily, and once 30 days or less remain it signs a new server certificate using that install's certificate authority (CA). It needs no token and makes no API call, and that install's proxy doesn't have to be restarted.

Two checks remain yours. First, verify renewal on each install of the tunnel stack. Second, read the CA's expiry date on the tunnel's page in claude.ai, because renewal doesn't check it. Installs that use your own server certificate, including every `kubectl apply` install, are the exception: you renew the certificate yourself.